Being near the user's iPhone is enough for a watch to sign back in to a Claude account with no action from the user. For that reason, choosing "Log out" on the watch's entry in the Active sessions list (Settings > Account) is not a lasting sign-out. This automatic sign-in applies to Claude for Apple Watch.